The analyst handoff template, part of the prospect-intake skill in Anthropic's Claude for Financial Advisors plugin, is divided into three numbered sections. The first, Per-Account Line Items, lists each account and its holdings. The second, Data Quality Flags, notes problems with an account or holding. The third, Inferred vs. Read, records where each figure came from.